# Decision Guide: Which `anthropic_models` Attribute to Check

The `anthropic_models` data source in the Anthropic Terraform provider (public beta) returns each model as an entry in `items`, with read-only capability details under `items.capabilities`. The attribute to read depends on what the application's requests will send.

## The application sets its own thinking budget

Check `items.capabilities.thinking.types.enabled`. Thinking type 'enabled' is extended thinking in which the caller supplies `budget_tokens`, and this attribute reports whether the model accepts that type.

## The application turns thinking off but wants progress updates between tool calls

Check `items.capabilities.thinking.types.between_tools`. Under thinking type 'between_tools', thinking is off, and whatever short progress updates the model writes between its tool calls are returned as thinking blocks. The two possible values carry different weight:

- False corresponds exactly to the case where the model returns a 400 for a request that sends 'between_tools'.
- True means that the model accepts the type, but the request can still be refused for some other reason. An effort level that the model does not permit with thinking off is one example.

## The application needs structured outputs

Check `items.capabilities.structured_outputs`. Its read-only Boolean `supported` tells whether the model supports structured outputs.

## Seeing the three flags together

This configuration prints the three values for each model, keyed by the model's unique `id`:

```hcl
data "anthropic_models" "all" {}

output "capability_flags" {
  value = {
    for m in data.anthropic_models.all.items : m.id => [
      m.capabilities.thinking.types.enabled.supported,
      m.capabilities.thinking.types.between_tools.supported,
      m.capabilities.structured_outputs.supported,
    ]
  }
}
```

Because `model_lifecycle` is omitted here, the list contains the `active` and `deprecated` models.